An esports tournament organizer links its Claude organization to a match-commentary tool at noon. The developer experiments with the credential that came back, and by mid-afternoon it no longer works.

That credential is the `access_token` from the code exchange in Linked billing, a Claude Platform OAuth beta. It belongs to the customer, is separate from your service account's token, can bill only that customer, and lasts up to 1 hour. New access tokens come from a `refresh_token`, which the exchange includes only when the requested scope was `billing:attribution offline_access`. That scope needs **Offline access** turned on for your app, and adding it for an already linked customer creates a new connection that replaces the earlier one.

Both tokens go into secret storage. A lost refresh token can't be fetched again unless you unlink the customer and they link once more.